ADLC is a plugin listed in the Claude marketplace on claude.com, on the page at claude.com/marketplace/plugins/adlc. The four letters abbreviate Agent Development Life Cycle, and the listing gives the full name as Agentforce Agent Development Life Cycle. According to its marketplace description, the plugin works with .agent files, from authoring them through to optimizing them.